`@anthropic-ai/bedrock-sdk`, Anthropic's TypeScript SDK for Amazon Bedrock, changed how its client runs in three releases. Version 0.3.0 (2023-10-25) adjusted retry behavior to exponential backoff. Version 0.6.0 (2023-12-06) added support for reading the base URL from an environment variable. Version 0.23.0 (2025-07-21) brought better edge runtime support.